**Design note: handling the Linked billing beta in a Claude API client**

*Context.* Our service bills some Claude usage to customers through Linked billing, a Claude Platform OAuth feature in which a customer's own Claude organization pays for requests that we mark with the `billing_policy` field. On the Claude API, the Messages API supports the feature with Beta status for all models.

*Decision 1: attach the header based on the field.* A beta header grants access to an experimental feature or a new model capability before it joins the standard API. For Linked billing the value is `user-profiles-billing-2026-10-01`. The client adds it whenever a request body contains `billing_policy`. Requests without the field are sent without it, as they don't require it.

*Decision 2: no separate availability logic for each model.* The beta status is the same on every model, so the rule for the header doesn't branch on the model name.

*Decision 3: leave the field in token counting calls.* The endpoint `/v1/messages/count_tokens` takes `billing_policy` when the beta header is present and does nothing with it. We won't write a step to remove the field, and the header rule from Decision 1 covers these calls.

*Decision 4: read batch results one by one.* If a bug marks a Message Batch request for a customer, only that request is refused, while the remainder of the batch proceeds normally. The results handler looks for individual `errored` results and resubmits those requests as ones that we pay for.